Two teammates at a logistics startup compared notes after Claude Code refused their requests on the same day. Both got a 400 response carrying the error code `claude_code_version_too_old`, yet their messages read differently, and their team lead Oren wanted to know whether this was one problem or two.

The code means that the Claude API refused the request because the Claude Code version is below a required minimum. That minimum has two possible origins: the selected model requires a newer version, or a newer version is required for the organization. The message text says which applies. Wording with `does not support this model` points to the model, while `or later is required for your organization` points to the organization.

Updating the Claude Code binary that made the request, then starting a new session, resolves both.